**A workspace-filtered list is not limited to enabled destinations**

When a Claude API caller asks which telemetry destinations cover a workspace, the answer can include destinations in either state, so a match does not show that a destination is enabled. A caller who needs to know reads the `state` object on each returned destination, which looks like `{"type": "enabled"}` for an enabled one. This state-independent matching is how the `workspace_ids[]` filter works on the beta endpoint `GET /v1/organizations/telemetry_destinations`.